**I'm new to product work. People keep pitching good ideas that don't really fit the feature we're speccing. What do I do with them, and how do I tell what fits?**

Two techniques from the write-spec skill in Anthropic's product-management plugin apply, and both are listed as ways to prevent scope creep.

To tell what fits, review the spec against the original problem statement and ask whether everything in it serves that problem. For the ideas that are good but not in scope, create a "parking lot", which is a place to record them outside the scope of the current work. The review identifies what doesn't belong in the spec, and the parking lot gives those ideas somewhere to go.